An MCP server is what a company builds under the Model Context Protocol (MCP) to make its product available to AI. A company such as Notion, Figma or Asana builds a single one, and it works with any compatible AI assistant, meaning any assistant that has implemented an MCP client. Developers therefore need only one integration for all AI connections. Because MCP is an open standard, servers published by developers or companies are compatible with any MCP client.